**Capacity planning when upgrading from a 4.x model**

A team moving from Claude Haiku 4.5, Claude Sonnet 4, Claude Sonnet 4.5 or Claude Sonnet 4.6 to Claude Sonnet 5.6 can't count on an existing priority commitment for the new model's traffic. Its capacity plan has to leave that commitment out. The reason is that Claude Sonnet 5.6 has no support for Priority Tier, a change that can affect an application even when all of its requests succeed.